**A teammate says an object initializer sets headers on the client**

*In review, a colleague suggested shortening my setup to `new AnthropicClient { ExtraHeaders = headers }`. It looks tidy. Any reason not to?*

The build will fail. In the Anthropic C# SDK, `new AnthropicClient { ExtraHeaders = ... }` doesn't compile. `ExtraHeaders`, the setting that adds HTTP headers to every Claude API request, can be supplied in two ways. The first is on a `ClientOptions` object handed to the constructor. The second is through `WithOptions`, which returns a copy of an existing client.

```csharp
var headers = new Dictionary<string, string> { ["anthropic-workspace-id"] = "wrkspc_..." };

AnthropicClient client = new(new ClientOptions { ExtraHeaders = headers });

var copy = client.WithOptions(options => options with { ExtraHeaders = headers });
```

Either form sends the header on each request made by the resulting client.